Two checks are applied when a batch of NPIs (10-digit provider numbers) is validated through the NPI MCP connector: whether each has a valid format, and what its registration status is in NPPES. In the Healthcare MCP Tool Reference that comes with Anthropic's Prior Authorization Review Skill, the tool that performs this batch validation is `npi_verify_credentials`.